Oskar approved the team's GitHub MCP server for Claude Code by listing its label, `github`. During a review, a developer showed him an unrelated server loading under that same label.

A `serverName` entry is not a security control in either `allowedMcpServers` or `deniedMcpServers`. It matches the label a user assigns, and a user can call any server `github`. For claude.ai connectors it matches the display name, which can change. To limit which servers run, Oskar should identify local servers with `serverCommand` and remote ones with `serverUrl`, in an allowlist restricted to managed settings:

```json
{
  "allowedMcpServers": [
    { "serverUrl": "https://search.example.com/mcp" },
    { "serverCommand": ["node", "server.js"] }
  ],
  "allowManagedMcpServersOnly": true
}
```

This goes in a managed settings source. `serverCommand` doesn't compare a server's `env` block, and some servers skip the allowlist check.